Among its examples, the zoom-meeting-sdk-windows skill (partner-built Zoom plugin, anthropics/knowledge-work-plugins) has three on meeting features of the Zoom Windows Meeting SDK. `examples/breakout-rooms.md` covers 5 roles and how to create, manage and join breakout rooms. `examples/chat.md` shows sending and receiving chat messages, with rich text, threading and file transfer. `examples/captions-transcription.md` handles live transcription and closed captions, including multi-language translation.